The `cma-sandboxes` Helm chart is the part of a self-hosted Claude Managed Agents Kubernetes install that runs agent tools. It runs a dispatcher and the sandbox pods in the namespace `cma`. The dispatcher finds work by polling the Managed Agents server, and it assigns every session a sandbox pod of its own. Inside that pod, a worker executes the agent's shell and file tools.